The dashboard for a grammar-explainer app on the Claude API has a single latency chart: how soon something appears on the learner's screen. After the developer changes the `display` field on the thinking configuration, which decides what streams while the model thinks, that chart improves and she is ready to ship.

One chart is not enough here. The time until the user first sees anything is the right main metric for a display change, but a display setting can make the answer itself arrive later even while it puts something on screen earlier. She should therefore record three numbers per request: time until anything is visible, time to first text, and time to finish. If the first number drops while the other two rise, learners are looking at thinking output sooner and getting their grammar explanation later. The quality eval runs alongside these timings.